An analytics engineer at an online retailer has linked the company's Snowflake warehouse to Claude. He is tired of copying queries back and forth and asks what will happen when a query breaks or returns odd numbers.

The link is a data warehouse MCP server, the connection through which Anthropic's Data Analyst plugin lets Claude query a warehouse directly. When one is connected, the plugin's `/analyze` skill gives Claude five instructions for gathering data:

1. Explore the schema to find relevant tables and columns.
2. Write the SQL query or queries that extract the needed data.
3. Execute the query and retrieve results.
4. If the query fails, debug and retry, checking column names, table references and syntax for the specific dialect.
5. If results look unexpected, run sanity checks before proceeding.

The last two instructions cover his two worries, so a failed query leads to debugging and a retry.